**Q: My Zoom Video SDK web chat sometimes throws when I send to everyone, and my catch block treats every failure the same. How do I tell the causes apart?**

Switch on `error.type`. The chat guide in the partner-built Zoom plugin (anthropics/knowledge-work-plugins) handles three values for calls such as `chatClient.sendToAll()` in the Zoom Video SDK for Web. `IMPROPER_MEETING_STATE` means the client is not in a session. `INSUFFICIENT_PRIVILEGES` means chat is disabled or the user lacks permission. `INVALID_PARAMETERS` means the message or the receiver is invalid.

```javascript
try {
  await chatClient.sendToAll('Hello');
} catch (error) {
  switch (error.type) {
    case 'IMPROPER_MEETING_STATE':
      // Not in a session
      break;
    case 'INSUFFICIENT_PRIVILEGES':
      // Chat disabled or no permission
      break;
    case 'INVALID_PARAMETERS':
      // Invalid message or receiver
      break;
  }
}
```